RoleDigest, a parameter of Anthropic's Enterprise Frontier Safeguards (EFS) CloudFormation template for a customer-held Amazon S3 bucket, is the 20-character value embedded in the names of the IAM roles that Anthropic assumes. Five of the stack's seven roles are:

- `anthropic-efs-${RoleDigest}-ingest`, for writing
- `anthropic-efs-${RoleDigest}-read`, for reading
- `anthropic-efs-${RoleDigest}-maintenance`, for maintenance
- `anthropic-efs-${RoleDigest}-media-erasure`, for erasing media
- `anthropic-efs-${RoleDigest}-verify`, for "Test setup" and later checks

The value belongs to one organization id, user profile ID and bucket name. With any other value, Anthropic cannot find the roles.